**Five mistakes when migrating Claude API calls out of limited sandboxes**

Teams on Claude Managed Agents (beta) that move Claude API calls out of `limited` cloud sandboxes should avoid each of the following.

**Probing a routine token to see whose it is.** A token that code sends to a `/v1/claude_code/routines/` URL is a Claude Code routine token, and a valid request starts a run. Ask the routine's owner, or switch to the claude.ai organization that owns the routine and read the Organization ID in claude.ai > Settings > Account. Treat the token as another organization's key even when that organization is trusted.

**Substituting a home key.** Swapping another organization's key for an API key or access token from the session's organization (the one running the session) leaves calls that the agent's tool settings, approvals and budget don't govern.

**Rotating a vault credential from the sandbox.** Code that archives or deletes a vault or vault credential and then saves a replacement can be left with neither. Once the first call succeeds, the old credential can't be used again, even if the save fails.

**Leaving background work in place.** A self-hosted worker should run on your own infrastructure. Calls that save vault credentials belong on your own machine, CI or servers, as does any call that the agent doesn't need during the session, that passes no work between agents and that doesn't come from a worker.

**Checking a trust change in an old session.** After an admin of the session's organization adds an ID under **Trusted organizations for sandboxes** on the Claude Console's Security page, which holds up to 20, running sandboxes stay as they were. Start a new session. There is no need to wait on the other organization, which has nothing to do.